**Q: A teammate's code calls `anthropic.NewClient()` with empty parentheses and it still authenticates against the Claude API. How?**

The key is coming from the environment. In the Anthropic Go SDK, the API key defaults to `os.LookupEnv("ANTHROPIC_API_KEY")`, so a client created with no arguments reads the `ANTHROPIC_API_KEY` environment variable.

To supply the key explicitly, pass `option.WithAPIKey`, imported from `github.com/anthropics/anthropic-sdk-go/v2/option`:

```go
// Key read from ANTHROPIC_API_KEY
client := anthropic.NewClient()
```

```go
// Key supplied in code
client := anthropic.NewClient(
	option.WithAPIKey("my-anthropic-api-key"),
)
```

Your teammate's version depends on that variable being set wherever the program runs, so check the environment if it works on one machine and not on another.